A key can be absent from request JSON, or it can be present with the value `null`, and the Anthropic Go SDK reaches these results by different routes. Absence is what a zero-value `omitzero` field gives you; the illustrative `anthropic.Origin{}` counts as omitted. A `null` has to be requested, with the function chosen by field type: `param.Null[T]()` for a `param.Opt[T]`, and `param.NullStruct[T]()` for a struct `T`.

```go
p.Name = param.Null[string]()       // optional string field
p.Point = param.NullStruct[Point]() // struct field (Point is illustrative)
```